**Q: Where does Claude's memory live on the 3P version of Claude Desktop? I figured Anthropic kept it on its servers.**

It stays on your machine. In Claude Desktop on third-party (3P), the deployment mode in which your organization's configured provider handles inference, Memory is stored on the device and not on Anthropic infrastructure. One limit applies to Memory here: nightly summary generation is not available in Chat on 3P. So Memory is among the features you can use in this mode, but don't expect Chat to produce a nightly summary.